**The domain in our MCP tunnel config had a typo, which I've edited. The certificate we supplied can stay as it is, right?**

Only if it passes a check against the correct domain. On a Claude Enterprise MCP tunnel with your own server certificate, that check comes first, before you apply anything. If a check fails, renew the server certificate for the correct domain.

Docker Compose installs have an additional check. From the deployment directory, print each host's certificate names:

```bash
sudo openssl x509 -in data/tls.crt -noout -ext subjectAltName
```

Compare the names in the output with the correct domain, and do so for every host. For a research preview tunnel in claude.ai, these steps hold only on release 3.0.0 or later.